A browser-testing agent works in lockstep: take a screenshot, perform a single click or keystroke, repeat. On Claude Opus 5, the developer guaranteed one action per step by combining `tool_choice` `{"type": "any"}` with `"disable_parallel_tool_use": true`. The agent is now moving to Claude Opus 5.5.

That "exactly one call" combination is gone on Claude API models that reject forced tool use, because `any` and `tool` return a 400. Those models are Claude Fable 5.2, Mythos 5.2, Fable 5.1, Mythos 5.1, Opus 5.6, Opus 5.5, Sonnet 5.6 and Sonnet 5.5. The upper limit is still available:

```json
{"type": "auto", "disable_parallel_tool_use": true}
```

This setting means at most one tool call per response, which includes zero. The agent's code supplies the lower limit by stating in the prompt that an action is expected, checking that a call was made, and retrying when it wasn't.